Background computer use in the Claude Desktop Code tab lets Claude work in apps you have approved while you keep working. Computer use is the feature through which Claude opens apps and controls the screen. Running it in the background is supported on macOS 15 or later, and on Windows with a Pro, Max, or Ultra plan. Computer use itself requires only macOS 14 or later on a Mac, so background running has the higher version requirement.